Claude 3 Haiku fine-tuning in Amazon Bedrock was announced by Anthropic on July 10, 2024, and it opened first as a preview. The feature let customers customize the model's knowledge and capabilities for their business, making it more effective for specialized tasks. In that announcement, Anthropic described Claude 3 Haiku as its fastest and most cost-effective model.